**What a session thread allows, compared with a session**

A session in Claude Managed Agents (beta) can be deleted, while a thread within it can only be archived. The remaining thread operations are listing and retrieving. Thread events are also narrower than session events, offering list and stream. In Python and TypeScript the calls are `sessions.threads.list`, `retrieve` and `archive`, plus `sessions.threads.events.list` and `stream`. Go names them `Sessions.Threads.List`, `Get` and `Archive`, plus `Sessions.Threads.Events.List` and `StreamEvents`.